A magic 8-ball, a pixel pet and a weather ticker are examples of apps a user might request for a Cardputer that has already been set up. Claude writes the MicroPython code and sends it to the device with no re-flash of the firmware. This way of adding apps follows the onboarding provided by cwc-makers, Anthropic's Claude Code plugin for the Code-with-Claude Makers Cardputer kit.